**Q: If I feed Claude for Manufacturing three supplier bids, will it just pick the winner for me?**

No. In the Claude for Manufacturing plugin, published in the anthropics/claude-plugins-official repository, supplier bids are handled by the `supplier-quote-request` skill, and its step 13 follows a rule titled "Recommend, never award". The skill tells Claude to recommend one bid for each quantity break (each order quantity that the request asked suppliers to price), or a single bid overall. That recommendation has to come with the reasons for it and with whatever argues against it. The decision itself stays with the buyer, who reads the recommendation and chooses.